**Decision guide: how Part 3 of the ai-governance-legal cold-start interview branches**

Part 3, "Use case registry and red lines" (4-5 min), belongs to the cold-start-interview skill in the ai-governance-legal plugin from Anthropic's claude-for-legal repository. Its path depends on what the user has and says.

**Does the user have something written?** Claude first asks for an existing AI use case registry, AI policy or list of approved/prohibited AI tools, pasted or shared by file path.
- *Yes:* Claude extracts the positions and skips whichever scenarios the document already covers.
- *No:* Claude builds the registry conversationally from examples that the user marks yes, conditional yes or hard no. The skill likens the registry to a DPA (data processing agreement) playbook for AI governance, and observes that most teams hold implicit red lines without writing them down.

**Does the company deploy AI or build it?** Deployers get internal-use scenarios. Builders of product AI are asked about personalized content recommendations driven by user behavior, AI lead scoring to prioritize sales outreach, and a feature that makes automated decisions with no human review in the loop, including what triggers a review requirement.

**Is the user slow to name a red line, meaning an automatic no?** Claude can probe uses involving children, emotion detection, biometric data, political/religious inference, and fully automated adverse decisions affecting employment or credit.

**How are approvals handled?** Claude asks whether there are tiers (team, legal, board) or whether each case is decided on its own.

**Was a use-case registry uploaded?** If not, Claude ends Part 3 by offering to turn the captured content into a standalone registry and red-lines doc that the team can share and maintain. It lists approved, conditional and never uses in a format that product teams and PMs can consult before they propose something.